Fatima reused her error-handling code from an earlier Claude Platform project, where it waited and retried whenever the service was too busy. In her new integration the busy responses fall through to a generic failure branch. The new code calls Claude Code's experimental routine fire endpoint, `POST https://api.anthropic.com/v1/claude_code/routines/{routine_id}/fire`, which starts a run of a routine (a saved prompt, repositories and connectors in Claude Code on the web).

The cause is a different status code for the same error type. Claude Platform returns HTTP 529 for `overloaded_error`, while the routine fire endpoint returns HTTP 503. Her old check looks only for 529, so it never matches. Fatima can add 503 to the check for this endpoint, or test the inner `error.type` of the error body for `overloaded_error`. The error means the service is temporarily overloaded, and the caller should retry after a short delay.